The Learning Commons plugin for Claude, which covers K-12 standards, skills, and learning progressions, provides three tools. Its Claude marketplace listing names them as follows:

- `find_learning_components_from_standard`
- `find_standards_progression_from_standard`
- `find_standard_statement`

All three names begin with `find_`, and the first two end in `_from_standard`.